The demos in anthropics/commerce-agents need Python 3.11+ and Node 22. Setup means cloning the repository, creating a virtual environment, installing the seven packages with their pinned dependencies, adding `ANTHROPIC_API_KEY` to `.env`, and running `npm ci` in `examples`, where the eight web apps share one workspace. The last command starts the retail demo, with the API on port 8000 and the storefront on port 3000.

```bash
git clone https://github.com/anthropics/commerce-agents.git && cd commerce-agents
python3 -m venv .venv && source .venv/bin/activate
pip install -r requirements.txt
cp .env.example .env
(cd examples && npm ci)
python scripts/run_demo.py retail
```